Pausing and finishing are reported by separate events for workflow runs in the Claude Managed Agents beta, on the stream of a session with dynamic workflows enabled. When a run is paused, such as at the session's budget, the stream sends `workflow_run.status_idle`. That notice might be absent if the pause follows an interrupt. To learn how a run concluded, read the `type` field of its `result`, which arrives in `workflow_run.status_ended`, the event marking the end of the run.